Giving every staff member access to AI tools by packaging them was one near-term goal for a nonprofit with around 1,250 staff. It sat beside two others: widening adoption through change management carried out in phases, and building out more custom skills for structured site autonomy, where center managers flesh out program ideas independently. These three priorities for Claude were set out by YMCA South Australia in the customer case study that Anthropic published about it.